**Q: Check run says "Code review skipped: PR Steward's own push". Meaning? And can I still get those commits reviewed?**

That title appears when Code Review skips a push made by PR Steward, the Claude feature that commits fixes to pull requests. It means the **Skip reviews of Steward's own pushes** switch is in effect for the repository, set either for the organization or in the repository's **Edit** dialog on the **Claude Ship** page.

To have Code Review look at the skipped commits, comment on the pull request:

```text
@claude review
```

Don't read a passing check as a finished review here. A required **Claude Code Review** check still passes after a skip, so those commits can merge unreviewed.